A comic-shop chain built its pull-list assistant on 4-series Claude models and has not planned an upgrade. The assistant's notes about customers' favorite titles now contradict one another, and the developer asks whether automated cleanup forces a move to the 5 series.

It does not. The cleanup feature is dreams, a research preview in Claude Managed Agents on the Claude API: Claude reads a memory store and past sessions, then writes a new store with duplicates merged and stale entries replaced. Three 4-series models are listed as supported:

* Claude Opus 4.8 (`claude-opus-4-8`)
* Claude Opus 4.7 (`claude-opus-4-7`)
* Claude Sonnet 4.6 (`claude-sonnet-4-6`)

He passes one of these IDs as `model` to `client.beta.dreams.create` in the Python SDK. No other 4-series model appears on the supported list, and the only Haiku model on it is Claude Haiku 5.5.